A locksmith dispatch app written in Go gives its agent three tools that the app executes itself. The developer wants each tool event to say how the permission check came out, yet the events arrive without that information.

In Claude Managed Agents on Amazon Bedrock (beta), calls to custom tools show up as `agent.custom_tool_use` events, and the field the developer wants is `evaluated_permission` (`EvaluatedPermission` in Go and C#, `evaluatedPermission` in Java and PHP). The events have no such field unless at least one custom tool has a permission policy set.

The remedy is to set `PermissionPolicy` on one or more of the three tools in the agent's definition. Python spells that field `permission_policy`, C# matches Go, and Java and PHP use `permissionPolicy`.